**What kinds of artifacts people create**

A design operations manager is curious about what formats his colleagues produce with Claude on an ordinary day, and wants the counts sorted by type of content.

Get Artifact Activity, an endpoint of the Claude API's organization Analytics API, reports this:

```
GET /v1/organizations/analytics/artifacts
```

It returns artifact-creation activity for a given day, broken out by MIME type, a content-format label such as `text/html`. There are 8 canonical MIME type values, including `other`, and each is crossed with shared versus private. Because that set is small and finite, the response is the full set of non-empty buckets rather than a ranked or paginated list. One caveat affects his comparisons across dates: Claude Code and Cowork artifacts report under `text/html` and are counted from 2026-08-17 onward, while earlier days contain claude.ai chat artifacts only.